**`count_tokens` in the Anthropic Rust SDK**

`count_tokens` is a method on `client.messages()` in the Anthropic Rust SDK (`anthropic-sdk-rust`). It accepts a `MessageCountTokensParams` struct, calls `POST /v1/messages/count_tokens`, and returns a `MessageTokensCount` when awaited. Its params type is distinct from `MessageCreateParams`, the struct that `create` and `create_stream` on the same accessor take.

```rust
// params: MessageCountTokensParams
client.messages().count_tokens(params).await // MessageTokensCount
```